Getting the same numbers the same way on every run is the reason the Claude for Manufacturing overnight report joins its exports and computes its figures in bundled code:

```
python3 -I <this skill's folder>/scripts/pulse_compute.py --exports <export folder> \
  --out pulse-output [--day YYYY-MM-DD] [--profile <profile_path>] [--rates <rates_path>]
```

A fallback covers two failures: no code execution, or a non-zero exit. Claude then joins through `data-consolidate` and reports through `daily-production-report` as the steps are written, states which happened, and never blends engine results with fallback results. Both the engine and the fallback rule are part of `morning-plant-pulse`.